**Q: Why do input tokens pile up faster in long conversations on Claude Opus 5.6 than they did on Claude Opus 4.1?**

One cause is the handling of thinking blocks, which hold the model's reasoning. Claude Opus 4.1 strips the thinking blocks of earlier turns. On Claude Opus 5.6 they stay in context, and they count as input tokens. A multi-turn Messages API conversation therefore carries its earlier reasoning forward in the input count.

The tokenizer can add to the difference: compared with Claude Opus 4.1, the same text can take up to about 35 percent more tokens on Claude Opus 5.6. Account for both changes when you revise cost estimates for long conversations.